Task 4 of the initiating-coverage skill in Anthropic's financial-services repository marks four of its charts as mandatory, meaning they must be present and may not be skipped:

```
chart_03: Revenue by product (stacked area)
chart_04: Revenue by geography (stacked bar)
chart_28: DCF sensitivity (2-way heatmap)
chart_32: Valuation football field (horizontal bars)
```

DCF means discounted cash flow, and the football field displays valuation ranges. The two revenue charts use data from the Task 2 financial model, while the other two use Task 3 valuation data.